**Q: Skeptical here. What do I gain from several agents in Claude Managed Agents, compared with one agent working through everything in order?**

The gains come from two properties. Agents can act in parallel, and each one works with its own isolated context. On complex work this helps improve output quality, and it can also improve time to completion, though the speedup is a possibility and not a promise.

The feature is called multiagent orchestration, and it is in beta. One agent coordinates with others inside a single session. It can delegate to subagents and read their reports, or write a dynamic workflow, a program that runs many agents in the background and combines their results. Every agent in a workflow run uses tokens, so a session budget should be set.